**Questions and answers on the pitch-deck skill's preparation and checks**

The pitch-deck skill in Anthropic's anthropics/financial-services repository instructs Claude on filling investment banking PowerPoint templates with source data.

*When does Claude consult the skill's reference files?* At task start, before any work begins, and it reads all four. The skill says not to wait until issues arise.

*What does each file supply?* Formulas for verifying figures, including CAGR and consensus, are in `calculation-standards.md`. PowerPoint XML patterns for tables, shapes and arrows are in `xml-reference.md`. Content mapping guidance for common slide types is in `slide-templates.md`, and `formatting-standards.md` addresses text, bullets, tables, charts and alignment.

*Does every job follow the same route?* No. An empty template goes through the Template Population Workflow. Slides that are already populated get their content extracted, modified and revalidated. Formatting defects on existing slides receive targeted fixes from the skill's "Common Failures" table.

*What happens in content mapping, the workflow's Phase 2?* Claude first opens the template and reviews it visually without modifying it. It then identifies placeholder areas and content boxes, maps source data to template sections, finds the colored guidance boxes left by the task creator, and notes data gaps or mismatches.

*What does the Phase 4 checklist look for in each slide image?* It checks that figures are identical wherever they recur across slides, that no placeholder formatting such as a large colored box of dumped data remains, and that nothing extends beyond the slide boundary. It also checks for matching font sizes in same-level boxes, consistent bullets, charts and tables that fill their areas, readable text, and real table objects rather than columns faked with `|` or tabs.